The cold-start-interview skill of the corporate-legal plugin, in Anthropic's claude-for-legal repository, gives Claude a specific extraction list for each of its two M&A seed documents. From the diligence request list, Claude takes the category structure, the materiality thresholds if they are stated, and the standard carve-outs. From the prior deal's issues memo, it takes the section structure, severity scheme, finding format, depth, and who the memo is addressed to.